**Decision guide: keep it escalated or de-escalate?**

This guide applies to a support issue that has already been escalated, meaning handed to a team such as engineering, product or leadership. It follows the customer-escalation skill in Anthropic's customer-support plugin (GitHub repository anthropics/knowledge-work-plugins), which holds that an escalation does not always remain one.

Ask four questions, one for each of the skill's de-escalation triggers.

| Question | If the answer is yes |
|---|---|
| Has the root cause been found, and can support resolve it? | De-escalate. |
| Has a workaround been found that unblocks the customer? | De-escalate. |
| Has the issue resolved itself? | De-escalate, but still document the root cause. |
| Has new information changed the severity assessment? | De-escalate. |

The first row has two parts. Finding the root cause counts as a trigger when the issue proves to be one that support can resolve. In the second row, the workaround has to unblock the customer.

The third row is the only one with an extra obligation attached. When a problem goes away without anyone fixing it, the skill still expects the root cause to be written down.

**If none of the answers is yes,** none of the listed triggers has been met, and the skill's best practices for a live escalation continue to apply. Support remains the owner of the customer relationship even though another team holds the technical issue. The agent also follows up proactively; the skill's wording is "don't wait for the receiving team to come to you."